The trajectory viewer is a debugging utility in Anthropic's computer use reference implementation. It loads a recorded trajectory and lets a developer step through the agent's turns, showing screenshots, thinking, tool calls, and usage per step. Anthropic's May 13, 2026 guide says it is best for answering "what did the model actually see, and what did it decide?" after a failed run. It starts with this command:

```
streamlit run viewer/app.py
```